Streaming with web fetch enabled places the fetch events inside the same event stream as the rest of a Claude Messages API response. Web fetch is the tool that retrieves webpages and PDF documents from URLs. The sequence runs as follows: Claude decides to fetch, the URL is streamed, the stream pauses while the content is retrieved, the fetch results are streamed, and Claude's response continues. Client code should expect that pause between the URL and the results.